**Q: I'm tracing startup timing in my Claude Agent SDK application. My in-process tool server gets registered through an `initialize` control request. At what point does it start connecting?**

It starts as soon as Claude Code processes that request. This applies to an SDK MCP server, meaning an MCP server whose custom tools are defined in your application code and run without a separate server process. When an `initialize` control request registers such a server, Claude Code's handling of the request is the moment the connection begins. For your trace, use the processing of `initialize` as the start marker, and keep in mind that it marks the beginning of the connection attempt, not its completion.